Amazon Bedrock, including bedrock-runtime, has no workspaces, and neither does the Google managed version of Claude Models on Google Cloud. On these platforms, the credit that a refusal issues for a cheaper retry on another model is tied to the identity of the caller. That binding applies to the `fallback_credit_token` returned by fallback credit, which is in beta on the Claude Messages API.